More tools and more instructions do not have to mean a larger fixed context for an agent on the Claude API. The technique is to bring detail in only when it is needed. For a growing tool catalog, where the detail is tool schemas, tool search applies it. For a growing body of guidance tied to particular tasks, the matching feature is Skills.